**Decision guide: `apiKeyHelper`, `awsAuthRefresh`, or `awsCredentialExport` in Claude Code**

Claude Code has several settings that run a command of yours to obtain credentials. The three compared here are each a string holding a shell command line, each can go in a user, project, local, or managed settings file, and each is unset by default.

**Your command outputs the credential for model requests: use `apiKeyHelper`.** A short-lived token from a vault is a typical case, as is any dynamic or rotating credential. The command runs through `/bin/sh` on macOS and Linux or `cmd` on Windows, and its output goes out as both the `X-Api-Key` and `Authorization: Bearer` headers. If it comes from project or local settings, an interactive session holds it until you accept the workspace trust prompt.

```json
{
  "apiKeyHelper": "/bin/generate_temp_api_key.sh"
}
```

**You use Amazon Bedrock and your refresh flow writes to `.aws`: use `awsAuthRefresh`.** Claude Code tests the current credentials against STS, runs the command only if the test fails, and then reads the updated `.aws` directory. Without the key, Claude Code leaves AWS refreshing to you.

```json
{
  "awsAuthRefresh": "aws sso login --profile myprofile"
}
```

**You use Amazon Bedrock and your flow prints credentials: use `awsCredentialExport`.** The command prints AWS credentials as JSON, and Claude Code always runs it when it's set, with no check of the ambient credentials first.

Between the two AWS keys, the deciding question is where the new credentials end up: in the `.aws` directory or in the command's output.